Seeing `api://<APP_ID>/.default` in the token request of an airline's lost-luggage reply bot, a developer assumed the Claude access rule should name its recipient as `api://<APP_ID>`. The exchange failed, because his Microsoft Entra tokens are v2.0.

With Workload Identity Federation, a federation rule decides which Entra tokens can be exchanged for an Anthropic access token. The rule's `audience` has to equal the token's `aud` claim exactly, and that claim depends on the token version. A v2.0 token holds the client ID of the audience app registration, the Entra app representing the Claude API. A v1.0 token holds the identifier URI passed as `resource`, such as `api://<APP_ID>`.

He decodes a real token, copies `aud`, and updates the rule:

```json
"match": {
  "audience": "<APP_ID>",
  "claims": { "oid": "<OBJECT_ID>", "tid": "<TENANT_ID>" }
}
```

Any difference between the two strings causes the exchange to be rejected.